Implied regulatory endorsement and unsupported superlatives both call for rework in an advisor's client-facing content. Saying "approved/vetted by the SEC," or presenting "RIA" (registered investment adviser) as a credential suggesting endorsement, falls in the first category. The second includes "#1," "leading," "best" or "top" with no substantiation and source, and superlatives about past picks with no fair-and-balanced context. These flags come from the July 2026 SEC compliance checklist in the compliance skill of Anthropic's Claude for Financial Advisors plugin.